**Q: In my MCP app, can I forward the user's question to Claude right away and sort out the tools afterward?**

Get the tools first. In an application that uses the Model Context Protocol (MCP) with Claude, your application server needs to know which tools are available before it asks Claude for help.

When a user submits a question such as "What repositories do I have?", your server asks the MCP client, its bridge to MCP servers, for a list of tools. The client sends a `ListToolsRequest` to the MCP server and receives a `ListToolsResult` with all available tools. At that point your server has both parts of the initial request to Claude: the user's question and the list of tools. It sends them to Claude together.